**Q: Just added SingleStore's plugin to Claude Code. How do I get it connected?**

Use the plugin's setup command:

```
/singlestore-setup
```

This slash command connects to SingleStore via the hosted MCP, where MCP is the Model Context Protocol, the standard Claude Code uses to reach outside tools and data. The command verifies your OAuth sign-in (OAuth being a standard for authorizing access to an account), selects an organization, and reports capabilities. It is one of four commands in the official SingleStore plugin for Claude Code, whose connector connects to `mcp.singlestore.com`.